**Q: We had a Claude Code Action review time out yesterday, and none of its inline comments appeared on the pull request. I assumed comments get posted as Claude writes them, so where did they go?**

Inline comments are posted as they are written only when the `mcp__github_inline_comment__create_inline_comment` call includes `confirmed: true`. When that is omitted, Claude Code Action buffers the comment, meaning it holds the comment back, and classifies it after the session ends. Real review comments are then posted, and test or probe comments are filtered out.

A run that is cancelled, times out or crashes before that point does not post its buffered comments. If your review's calls left out `confirmed: true`, the timeout explains why nothing reached the pull request.